**`CLAUDE_CODE_RESUME_INTERRUPTED_TURN` in Claude Code**

`CLAUDE_CODE_RESUME_INTERRUPTED_TURN` set to `1` makes Claude Code resume automatically when the previous session ended in the middle of a turn. It is used in SDK mode, where it lets the turn continue without the SDK having to send the prompt again. To switch it off in SDK mode, either unset the variable or give it the value `0`. Continuing conversations after a reload in the VS Code chat panel is a separate topic.

```bash
export CLAUDE_CODE_RESUME_INTERRUPTED_TURN=1
```